**Is there an API call that shows how our Claude organization scores on its security controls?**

Yes. The Compliance API has an endpoint for this:

```
GET /v1/compliance/organizations/{organization_id}/security_posture
```

Put the organization's UUID in place of `organization_id`, and include the required `anthropic-version` header. The response lists the organization's security controls together with their current results. Those results are evaluated at the time of the request, so they describe the organization as it stands when you call. Each control also comes with its attestation when the endpoint returns one for that control. The response's `type` field always holds the value `security_posture`.